# Worked example: a weekly action-item list with Claude Tag

A team on an Enterprise account has added Claude to its Slack channel with Claude Tag, the product that lets Claude work inside a team workspace on Team and Enterprise accounts. Claude has been given access to the team's Google Drive and Asana.

**The request.** Priya wants a single view of unfinished work, so she writes to Claude in the channel:

> "Compile a list of outstanding action items for this week. Check the threads from the last three days in this channel, our meeting notes in Google Drive, and our open Asana tasks."

One message covers three sources. Complex requests of this kind can be made straight from the channel, because Claude Tag is able to search through whatever it has access to, whether that is chat history, shared documents or the team's connectors and tools.

**Visible progress.** Claude breaks the task into steps. Everyone in the channel, Priya's colleagues included, can see how far it has come.

**A teammate joins in.** Marcus reads the request and asks Claude to group the items by owner. He doesn't have to route this through Priya, since anyone in the channel can build on an existing request. He could equally have given Claude a new task.

**Work continues unattended.** Priya turns to another priority while Claude keeps going. Claude will tell her when the list is finished, or earlier if a decision needs her input.

**Following up.** Later, away from her desk, Priya checks in from another device that her workspace is connected to and asks a follow-up question about the list. Any device with that connection serves for checking in.